**Server-side Web Search and Bedrock Mantle**

Server-side Web Search is not supported when Claude Desktop on 3P (Claude Desktop set up for third-party inference) uses the Amazon Bedrock Mantle provider. Mantle is Amazon Bedrock's Anthropic-native API surface and speaks the Anthropic Messages API directly, but that does not bring server-side Web Search with it. The standard Amazon Bedrock provider has the same limit.